Fear of generic output kept some Jamf employees skeptical of Claude during the company's Claude Enterprise rollout. What shifted their view, as Anthropic's customer story reports it, was watching a coworker get a strong first draft from Claude, one they could refine in minutes where the job had taken hours. Among the triggers that won over skeptics at Jamf, which manages and secures Apple devices, the most common was this one: communications drafting.